**One refusal, step by step: what is billed at each stage**

Consider a research assistant on Claude Platform that runs server tools, starts an answer and is then refused. Its request used the fallback credit beta (`fallback-credit-2026-07-01`), so the refusal came with a token that a retry on another model, the fallback model, can redeem.

**Stage 1: the refused request.** Some server tools ran before the refusal. Fallback credit will not return their cost, and it doesn't refund the refusal either.

**Stage 2: a rejected attempt.** Suppose the first retry is rejected by the API. Nothing is billed for it.

**Stage 3: choosing how to retry.** The application can start the answer again or, when possible, continue from the partial response. Continuing is the cheaper path: the fallback model produces only what remains of the answer, and the finished server tools aren't billed a second time.

**Stage 4: the credited retry.** Its tokens are priced as follows.

| Tokens | Price |
| --- | --- |
| Read from cache by the refused request | The fallback model's cache read price (it differs by model), not its write price |
| Partial response sent back | Normal input |
| Everything else | Usual model prices |

**An alternative ending.** Had the retry been served at the normal price instead, that charge would be final. The platform never applies the credit afterward to a retry that has already been served.